For a seminar paper on AI companies in Europe, a media studies student in Leipzig wants to know whether Anthropic says anything publicly about the size of its EU audience. So far she has been piecing together impressions from forum posts.

Anthropic does publish information on this. In accordance with its obligations under Article 24(2) of the DSA, it reports on the average "monthly active recipients" of its online services in the European Union, and that average is calculated over a six-month period. The student can find the statement on the Claude Help Center page "Designated Point of Contact for Users in the EU", under the heading "European Union Monthly Active Recipients". When citing it, she should use the term "monthly active recipients", describe the measure as an average across six months, and name Article 24(2) as the reason Anthropic publishes it.